To save the help desk some time, a developer at an insurance brokerage built a small diagnostic screen. When labeling a claude.ai project fails with `404`, the screen makes the operator pick one of four reasons, and it won't close until one is chosen.

The four reasons are real. The Admin API endpoints for project tags (labels that classify Claude Enterprise usage and cost, in beta for eligible Claude Enterprise organizations) return `404` for projects protected with trusted devices, deleted projects, other organizations' projects, and projects that claude.ai creates for a feature of its own. They are not the complete set, though. Requests for other projects can return `404` too, so an operator may rule out all four and still see the error. The screen needs a fifth choice for an undetermined cause, and its wording should present the four cases as possibilities.